The `networking` setting belongs to the environment in Claude Managed Agents, the sandbox config that agents can share. Its effect on the web tools depends on the option chosen: `limited` holds `web_fetch` and `web_search` to the hosts named in `allowed_hosts`, and no other option restricts them. The `allowed_hosts` list also governs the sandbox, so a site added for the sake of a web tool becomes reachable from the sandbox as well.